A quiet log is no exemption when Anthropic replaces the ECDSA key of the beta Access Transparency transparency log. Whether or not an organization's log has gained entries, its most recent checkpoint (the signed commitment to the log's contents) is issued again under the replacement key. This happens for all organizations on the very day that signing with the new key begins, a day called the switch date.